**Q: We have a camera feed and I'd love to be told when something happens on it. Can VideoDB's Claude plugin deal with live footage, or only finished files?**

It handles live footage through a skill named `screen-recorder`. In the VideoDB plugin's Claude marketplace listing, that skill covers screen recording and live video, with a stated condition: prior notice and consent from affected people. The skill connects cameras or live streams, and the listing names three stream types, RTSP, RTMP and HLS. It also monitors events and sends webhook alerts, which is the part that matches your wish to be told when something happens. Give notice to the people affected and get their consent before you record or connect the feed.